**Q: We use Claude Fable 5.1 on Microsoft Foundry (hosted on Anthropic) and turn effort down for follow-ups. Management wants the Azure-hosted option. Same Foundry, same support, yes?**

No, and your model is one of those affected. Per-message effort, the Messages API beta that changes effort mid-conversation through a system message, covers ten models when Foundry is hosted on Anthropic and five when it is hosted on Azure.

The five that carry over are Claude Opus 5.5, Opus 5, Sonnet 5.6, Sonnet 5.5 and Haiku 5.5. Missing from the Azure-hosted list are Claude Fable 5.2, Fable 5.1, Mythos 5.2, Mythos 5.1 and Opus 5.6. To keep the feature you would either remain on the Anthropic-hosted option or move to one of the five, still sending `mid-conversation-output-config-2026-07-01`.